A customer success manager learns that her main contact at a logistics company has left, four months before the contract is up for renewal. She no longer knows which people there take part in the decision or whom to approach next.

The `stakeholder-map` skill in the Endgame plugin for Claude is meant for questions like hers: who is involved and who to engage. The plugin's marketplace listing says that it builds or updates a stakeholder map for an account, opportunity, renewal, implementation, buying committee, executive relationship or deal team. Because it can update a map as well as build one, it applies whether she has an outdated map or none.

With the Endgame plugin added to Claude, she asks who is involved in the logistics company's renewal and who to engage now that her contact is gone.